**Code review: a custom tool handler that runs everything**

A developer submitted this Python handler for a Claude Managed Agents (beta) session. Here `call` is an `agent.custom_tool_use` event held as a dictionary, and `run_tool` and `send_result` are the application's own functions.

```python
def handle(call):
    send_result(call, run_tool(call))
```

**Finding.** Custom tools are executed by the application, so the application must look at the call's `evaluated_permission` before executing. This handler never does. Once the tool has a permission policy, it can run denied calls and calls awaiting approval.

**Suggested rewrite.** `is_closed` and `confirm` are also application helpers. `confirm` sends a `user.tool_confirmation` event and returns `True` if it approved the call.

```python
def handle(call):
    outcome = call["evaluated_permission"]
    if outcome == "allow":
        cleared = True
    elif outcome == "ask":
        cleared = confirm(call)
    else:
        cleared = False

    if cleared and not is_closed(call):
        send_result(call, run_tool(call))
```

**What each branch does.** An `allow` call goes straight to execution, and its result is sent back. An `ask` call runs only after approval. A `deny` call is skipped, and the agent gets a tool result telling it that the call was denied.

**The last condition.** A call can close before the application reaches it, such as after an interrupt. Such a call should be skipped, which is why `is_closed` is tested just before `run_tool`.

**Porting note.** The field's name follows each SDK language: `evaluatedPermission` in Java and PHP, `EvaluatedPermission` in C# and Go.